`model_changed`, `system_changed` and `tools_changed` are three types of `diagnostics.cache_miss_reason`, the Claude Messages API response field that explains why the prompt cache could not fully reuse a previous request's prefix.

- `model_changed`: the request's `model` or `speed` differs from the previous request's.
- `system_changed`: the request's `system` differs from the previous request's.
- `tools_changed`: the request's `tools` differ, for example because tools were added, removed or reordered.

The previous request is the one identified by `diagnostics.previous_message_id`.